An online shop's support agent has already sent a replacement order through one of its tools when the next streamed reply fails. The developer tried looping over the same object again, which did not work. Restarting from the customer's first message risks sending the order twice.

In the Claude TypeScript SDK, the beta tool runner, which executes Claude's tool calls, cannot be iterated again once consumed. A retry needs a new runner, built from the old one's `params`:

```typescript
runner = client.beta.messages.toolRunner({ ...runner.params });
```

`runner.params` holds the conversation so far. The failed turn was never appended to it, so the new runner re-issues that turn and does not re-run tool calls that had completed, such as the replacement order. Declaring the variable with `let runner` allows this reassignment inside the `catch` block that wraps the `for await` loop.